**My support engineers pair with a Claude Fable 5.2 agent and say they never know what it intends or where it ended up. Is there tested wording?**

Yes. For cases where a human is directly in the loop, add this to the system prompt:

```text
Before you start, say in a line what you're about to do; brief updates while you work help the user follow along. Close with a short recap that stands on its own (what you found, what you did, and what's next), so a reader who only sees the last message has the full picture.
```

With this text, Claude Fable 5.2 wrote a message before its first tool call in every run of Anthropic's coding tasks. Output tokens per task went up by roughly 20 percent. Add it in new conversations only, since resuming a stored conversation with a changed `system` can fail the prefix check and return a 400 error.